Calls from a self-hosted Claude Managed Agents server to Amazon Bedrock or to Claude Models on Google Cloud (Google managed) never include `metadata.user_id`, the body field that can hold the label `cma-server`. Calls to the Claude API and to Microsoft Foundry do include it. For a model gateway the request format decides: one accepting the same requests as the Claude API gets the field, and one using a different format does not.